Priya runs a gateway that sits between AI clients and a Model Context Protocol (MCP) server producing slow financial reports. Clients keep asking whether their report is finished, and she wants to know which of those calls the gateway can repeat or answer from a cache.

The MCP Tasks Extension, proposed in SEP-2663, draws that line for her. It lets a server answer `tools/call` with a task handle that the client polls, and it separates reading from writing. `tasks/get` is a pure, idempotent read, so any layer, including her gateway, can cache or replay it safely. Write semantics, along with their eventual-consistency window, live in `tasks/update`, so she treats that method as a write.

SEP-2663 was created on 2026-04-27 and has Final status. It is a historical record of the accepted design, and Priya checks the current MCP specification for authoritative requirements.